**Q: One plugin marketplace, but I want one plugin mandatory and another hidden. Possible in Claude Desktop 3P?**

It became possible with Claude Desktop v20.3155.1 (2026-12-24), which added settings for single plugins in third-party (3P) deployments. In the marketplace's `allowedPluginMarketplaces` entry, set `installationPreference` to `by_plugin`. The entry's `plugins` can then give each plugin one of four values:

- `available`
- `auto_install`
- `required`
- `not_available`

For your case, the mandatory plugin gets `required` and the one you want kept out gets `not_available`.

Update all devices before you deploy this. Older versions of Claude Desktop ignore the entry. Claude Code in a terminal ignores it too, so these per-plugin choices don't reach people working there.